**I'm not a lawyer and we just got an EEOC charge. Will the employment-legal plugin simply draft our reply from the investigation file?**

Not without a check first. The internal-investigation skill in Anthropic's claude-for-legal employment-legal plugin has a consequential-action gate for content meant for an external response: an EEOC, DFEH or state agency charge response, a reply to a plaintiff's-counsel demand letter, a regulator response, or any formal complaint reply. Before producing such content, Claude is told to read `## Who's using this` in the plugin's configuration:

```
~/.claude/plugins/config/claude-for-legal/employment-legal/CLAUDE.md
```

If the role there is Non-lawyer, the skill has Claude ask whether you have reviewed the response with an attorney. It instructs Claude not to produce an external-response draft past the gate without an explicit yes.